A search engineer used a trigram add-on at her previous job, which ran PostgreSQL, and now wants the same thing at a company on MySQL. The VillageSQL Skills plugin, made for VillageSQL (MySQL with extensions), offers an example prompt for exactly this move, using its `vsql-extension-builder` skill:

```
/vsql-extension-builder Port the pg_trgm trigram extension from PostgreSQL to MySQL
```

A request phrased as a port activates the skill's PostgreSQL porting guide, a dedicated guide for bringing PostgreSQL extensions over to MySQL. The skill then walks through the adaptation with her. She needs the plugin installed from the Claude marketplace before invoking the command.